A systems administrator at a university lab wants every workstation to run Claude Code with the same few MCP servers. He searches the claude.ai admin console for a place to define them. The feature he needs, `managed-mcp.json`, cannot be set through server-managed settings. It is a file that defines a fixed server set with exclusive control: every user gets the listed servers, and servers they configure in Claude Code don't load.

The file lives in a system path, one of:

```text
/Library/Application Support/ClaudeCode/
/etc/claude-code/
C:\Program Files\ClaudeCode\
```

He can deliver it with MDM, GPO, fleet management, or any process that has administrator privileges. His existing fleet management tooling qualifies, so he adds the file to the lab's standard rollout.